**Q: At startup, Claude Code showed `commands path not found` on a row labeled `synced[0]`. I never wrote a plugin with that name. Did I break something?**

A tag such as `synced[0]` labels the row for a plugin synced from claude.ai. Before Claude Code v2.1.299, this message could appear on such a row at startup when another Claude Code session on your machine had updated the plugin moments earlier and moved its files.

Restart Claude Code and the plugin loads. To stop the message from showing up for this reason, update to v2.1.299 or later. In general, `commands path not found` means Claude Code resolved a path from `plugin.json` or a marketplace entry against the plugin root and found nothing there.